If an allow rule or a `PreToolUse` hook's `"allow"` fails to get an `rm` or `rmdir` command through Claude Code, the command may be a recognized critical-path removal, which neither can approve. No permission mode auto-approves these removals or Bash commands carrying the flag `Dangerous rm operation not ruled out`, except the ones the auto mode classifier decides. Two other routes exist: `bypassPermissions` mode lets you switch off the dangerous `rm` prompt, and some removals in inline scripts can be approved by the sandbox's auto-allow mode.